**Claude Sonnet 5.5's two exceptions among Claude Sonnet 5.6 migrations**

Claude Sonnet 5.5 stands apart from the other six starting models for Claude Sonnet 5.6 in two ways. Its checklist alone lacks the step to replace forced tool use with `auto` and strict tools, a step listed for Claude Sonnet 5, 4.6, 4.5, and 4 and for Claude Haiku 5.5 and 4.5. Its checklist is also the only one that says to move heavy traffic gradually on the Claude API.